**A toggle that lets Claude use an expensive capability until it is switched off**

An application may give users a toggle that authorizes something costly for the rest of the session, such as starting multiagent workflows automatically. Claude has to learn that consent was granted, be reminded briefly every several turns, and be told when the toggle goes off. The grant should carry operator authority and should not disturb the cached conversation. On the Messages API, with a supported model such as `claude-fable-5-1` or `claude-sonnet-5-6`, this session-level mode can be implemented with mid-conversation system messages appended to `messages`.